# Worked Example: Planning an Onboarding Sequence with the Zoom Users API

A developer wants a script that adds a new employee to Zoom, places them in a division and adds them to a contact group. She plans the calls from `skills/rest-api/references/users.md` in the partner-built Zoom plugin of Anthropic's knowledge-work-plugins repository. That file mirrors Zoom API Hub's OpenAPI document at https://developers.zoom.us/api-hub/users/methods/endpoints.json and sets the base URL as `https://api.zoom.us/v2`.

Her sequence looks like this:

```
GET  https://api.zoom.us/v2/users/email
POST https://api.zoom.us/v2/users
GET  https://api.zoom.us/v2/users/{userId}
POST https://api.zoom.us/v2/divisions/{divisionId}/users
POST https://api.zoom.us/v2/contacts/groups/{groupId}/members
```

The first call checks a user email (`userEmail`). It needs no user ID in the path, a trait it shares with `/users/vanity_name` for checking a PM room, `/users/summary` for the user summary and POST `/users/features` for bulk feature updates.

Next, POST `/users` creates the account (`userCreate`), and GET `/users/{userId}` fetches it (`user`). Later corrections would use PATCH on that path (`userUpdate`), removal would use DELETE (`userDelete`), and GET `/users` lists users (`users`).

The fourth call assigns a division (`assigndivisionMember`); a GET on the same path lists division members (`listDivisionMembers`). If the division did not exist yet, she would create it with POST `/divisions`, and she could read, update or delete it at `/divisions/{divisionId}`.

For the last step she uses `/contacts/groups`, not `/groups`, because contact groups have their own endpoints. That prefix lists and creates contact groups, supports GET, PATCH and DELETE on `/contacts/groups/{groupId}`, and takes GET, POST and DELETE on its `members` path.